Last week a financial analyst attached a spreadsheet to a conversation and had Claude produce a summary file. She has since lost track of both her original and the result. With Claude Desktop on third-party (3P), the place to look is that session's working directory, which every Claude tab session has under `local-agent-mode-sessions/` in the application-data directory. Its `uploads/` subdirectory holds copies of the files attached to the conversation, and copies of long pasted texts as well, so her spreadsheet belongs there. Files that Claude creates are in the `outputs/` subdirectory. The working directory also contains `audit.jsonl`, the session audit log of that one task or Chat conversation. On her Mac, the application-data directory is `~/Library/Application Support/Claude-3p/`.